Awaiting `generateToolResponse()` on a tool runner (beta) from the Claude API's TypeScript SDK yields the message of tool results that is about to go to Claude. Call it when `message.stop_reason === "tool_use"`, make sure its `content` is not a string, and mutate the `tool_result` blocks where they are. The runner then appends the assistant message and the mutated response by itself, so `pushMessages` is unnecessary. Here each result gets `cache_control` for prompt caching.

```typescript
for await (const message of runner) {
  const toolResultMessage =
    message.stop_reason === "tool_use" ? await runner.generateToolResponse() : null;

  if (toolResultMessage && typeof toolResultMessage.content !== "string") {
    for (const block of toolResultMessage.content) {
      if (block.type === "tool_result") {
        block.cache_control = { type: "ephemeral" };
      }
    }
  }
}
```